**A note to a new teammate about the token file in our pods**

You asked what `/var/run/secrets/anthropic.com/token` is. Our pods call the Claude API through Workload Identity Federation (WIF), and that file holds the JSON Web Token (JWT) that proves which Kubernetes service account a pod runs as.

Kubernetes creates the file from a projected volume:

```yaml
volumes:
  - name: anthropic-token
    projected:
      sources:
        - serviceAccountToken:
            audience: https://api.anthropic.com
            expirationSeconds: 600
            path: token
```

A fresh JWT is written there and rotated before the 600 seconds run out. We mount the volume read-only at `/var/run/secrets/anthropic.com`, and `path: token` supplies the file name. `ANTHROPIC_IDENTITY_TOKEN_FILE` points to the full path. Four more variables accompany it: `ANTHROPIC_FEDERATION_RULE_ID`, `ANTHROPIC_ORGANIZATION_ID`, `ANTHROPIC_SERVICE_ACCOUNT_ID` and `ANTHROPIC_WORKSPACE_ID`. The workspace variable is required when the rule covers multiple workspaces.

Three claims in the JWT matter on Anthropic's side. The `sub` claim is checked against `subject_prefix` in our federation rule, and the rule's `audience` repeats the audience from the volume above:

```json
"match": {
  "subject_prefix": "system:serviceaccount:inference:inference-worker",
  "audience": "https://api.anthropic.com"
}
```

We spell out the namespace and the account name in full, because a match should be as specific as the workload allows. If you change the audience or lifetime in a pod spec, make sure it is still what the rule expects.

The third claim is `iss`. Our issuer URL, `https://kubernetes.default.svc.cluster.local`, is private, which works because we registered `"jwks": {"type": "inline", "keys": [...]}`. In that mode Anthropic compares `issuer_url` with `iss` and never tries to connect to it.